**When a plugin's hook directory disappears during a Claude Code session**

A Claude Code session loads a plugin's hooks from a particular directory, and if that directory later vanishes from disk, those hooks stop running. Hold off on reinstalling, even when the error text suggests it. Typing `/reload-plugins` at the Claude Code prompt comes first, because reloading picks the hooks up from wherever the plugin's directory is now. You can recognize this situation by the hook error `Failed to run: Plugin directory does not exist: <path>`.